Finding the elements of a claim that still lack support is the main job of one skill in Anthropic's anthropics/claude-for-legal repository on GitHub. That skill treats gap detection as its priority output and attaches a pin cite to each cell it fills. It handles two kinds of chart: civil element charts covering any cause of action or defense, and patent claim charts prepared for infringement, invalidity or review. It can build a new chart or review an existing one. The skill is `/claim-chart`, and it belongs to the litigation-legal plugin.